**Reading file store log lines**

The line `the file store failed its check` in a self-hosted Claude Managed Agents log points to a problem with the storage for the Files API (preview), and its `error` field explains why. The good outcome reads `the file store works: the server wrote, read and deleted an object`. With both lines absent, check the logs for whether the server came up. These messages come from the store test that every server performs at startup. On Docker Compose, view it with `docker compose logs cma-server | grep 'file store'`. On Kubernetes, use:

```bash
kubectl -n cma-server logs -l anthropic.com/role=server --tail=-1 | grep 'file store'
```